Java code for the Claude API that handles JSON values or a streamed response needs types from outside the `com.anthropic.models` packages. In the Anthropic Java SDK, the JSON-related classes `JsonSchemaLocalValidation`, `JsonField` and `JsonValue` belong directly to `com.anthropic.core`. The stream type takes a longer path and is imported as `com.anthropic.core.http.StreamResponse`. Covering all four takes two lines:

```java
import com.anthropic.core.*;
import com.anthropic.core.http.StreamResponse;
```